**Frameworks marked "Partial" for skills, tasks and client credentials in MCP**

Long-running asynchronous work through Tasks (`io.modelcontextprotocol/tasks`) and skill discovery through Skills over MCP (`io.modelcontextprotocol/skills`) are both partially supported by Microsoft Agent Framework. Machine-to-machine auth through OAuth Client Credentials (`io.modelcontextprotocol/oauth-client-credentials`) is partially supported by Strands Agents. The community-maintained Extension Support Matrix of the Model Context Protocol (MCP) lists these entries under libraries for building your own client or agent, and it tracks auth extensions apart from core MCP authorization features.